**`rds.force_ssl=1` in the Claude apps gateway database**

`rds.force_ssl=1` makes the Postgres server reject plaintext connections. The Claude apps gateway AWS example sets it in a DB parameter group named `claude-gateway-db`, of family `postgres16`, which the gateway's Amazon RDS for PostgreSQL 16 instance then uses. The group is created and modified before the instance itself is created.

```bash
PG_VERSION=16
PG_FAMILY="postgres${PG_VERSION}"
aws rds create-db-parameter-group --db-parameter-group-name claude-gateway-db \
  --db-parameter-group-family "$PG_FAMILY" \
  --description "Claude gateway - require TLS on every connection"
aws rds modify-db-parameter-group --db-parameter-group-name claude-gateway-db \
  --parameters "ParameterName=rds.force_ssl,ParameterValue=1,ApplyMethod=immediate"
```